A federation issuer in Workload Identity Federation for the Claude API corresponds to one Idira Secure Workload Access (SWA) trust domain. If your workloads span more than one trust domain, register one federation issuer for each. The reason is that every SWA trust domain has its own issuer URL and its own signing keys for the JWT-SVIDs, the short-lived identity tokens, that workloads exchange for Anthropic access tokens.